**`ant auth status` says API key mid-migration: did I misconfigure something?**

*Panicking slightly. I set up Workload Identity Federation alongside our static Claude API key, ran the status command, and the key won.*

That's the expected result at this stage. A no-downtime migration runs `ant auth status` twice.

The first run happens inside the workload, with federation configured and `ANTHROPIC_API_KEY` still set. The key sits above the federation tiers in the SDK's credential precedence, so it wins. Inspecting SDK debug logs is an alternative for this check.

The second run comes after you unset `ANTHROPIC_API_KEY` everywhere it is injected: CI secrets, the container environment and shell profiles. This time, confirm that the federation source wins. Delete the key in the Claude Console once the workload is running on the federated token.